**`status: "failed"` equals `is_error: true`**

`status: "failed"` and `is_error: true` are two spellings of one meaning in a Claude API `tool_result` block: the call ended with an error. They share a constraint as well, which is that `content` must be text and can't be empty. A block uses one field or the other. Carrying both `status` and `is_error` isn't allowed, whatever values they hold.

```json
{
  "type": "tool_result",
  "tool_use_id": "toolu_01",
  "content": "Job 12 stopped: the test runner ran out of memory.",
  "status": "failed"
}
```